**Will "API / Terraform read-only mode" break my Terraform runs?**

*The Claude Tag admin settings have a switch called "API / Terraform read-only mode". That sounds like it makes the API read-only and blocks our writes. Should I leave it off?*

The label is misleading you. That switch turns on Claude Tag read-only mode, which restricts people making manual changes in claude.ai and Slack. It places no limit on Terraform or on the API. Each endpoint of the Claude Tag API (beta, Claude Enterprise organizations only) gives identical responses with the mode on and with it off, so your runs continue to work as before. Turn it on if you want setting changes to come through your Terraform configuration.